**Opus 5.6 and Sonnet 5.6 on Enterprise plans in Claude Code**

Opus 5.6 and Sonnet 5.6 were off at first on Enterprise plans when Claude Code 2.1.354 shipped on December 21, 2026. An admin could turn them on. After that, the model names `opus` and `sonnet` used the 5.6 models, and so did picks of a 5.5 model that users had saved. The default model was handled separately: on Enterprise it was set to stay on Opus 5.5 until January 5, 2027.